The floor schematic of the `daily-production-report` skill, in the Claude for Manufacturing plugin, follows the rule that safety leads. A machine with a safety-flagged diagnosis record is outlined in the critical colour and carries the words "see safety block". The safety block stays the first thing under the report's title, above the schematic. A record that is blocked because its `safety_flagged` value is missing does not colour its machine; that machine carries "blocked, safety status unknown" instead.